**Decision guide: will Claude Code's privacy mod read `fetch.py`?**

Suppose `fetch.py` holds the signed-in account's email address and the word `User-Agent`, the pairing that Claude Code's privacy mod refuses. Whether a shell line that names the file is refused depends on these questions.

**Is the name inside a git or gh command?** Those commands are taken out before the search, so `git add fetch.py`, a multi-line commit message or a pull request body may name the script. Other spellings of git get no such treatment: `"git"`, `(git`, `env X=1 git`, `git.exe` and `NAME="Jo Smith" git add` are read like any other line.

**Does the line only touch files?** It does when every command starts with git or another word in the `TOUCH_WORDS` list (`gh`, `cat`, `sed`, `mv`, `chmod`, linters, formatters, test runners, `Get-Content`), after plain `VAR=value` assignments and one `python -m`, `uv run`, `npx` or `bunx`. The word must be bare, so `./cat` doesn't qualify. Such a line has no scripts read.

**Does it hold a construct that ends the exemption?** Among these are a backtick, `$(` other than `$(cat <<`, `<(`, `>(`, `@(` and `<<<`.

**Is the name one that the search finds?** The mod matches words and does no parsing. It looks for relative names with a script's extension and `./name` with no extension, one level only, up to `MOST_SCRIPTS` per line, and only in the line that the tool runs.

A line that isn't exempt has the script read, so this one is refused:

```
mv fetch.py g.py && python3 g.py
```

False refusals follow and are accepted for simplicity, among them `sudo rm fetch.py` and `python3 ok.py && cat fetch.py`. Real curl's `-user` (`-u ser`) beside the address is another, as is a script with an identity word and the address in an `@author` tag.